**Q: I assumed images were just more message content as far as caching goes. We're building on Claude's browser use tool, and we're thinking of stripping all screenshots from some requests. Harmless?**

That assumption needs one correction. On the Claude API, whether images are present or absent is itself a change that invalidates the messages cache, which is the cached conversation history. The browser use tool is subject to this: screenshot presence affects the messages cache, exactly as it does with the computer use tool.

Alternating between requests that contain screenshots and requests that contain none will therefore cost you message-level cache hits. The tools and system caches sit earlier in the `tools` → `system` → `messages` hierarchy, so toggling images does not invalidate them.